A board game studio tags its Word rulebooks and PowerPoint pitch decks with Microsoft Purview sensitivity labels, and its developer wrote one check for staff uploads to Claude: blocked label or not. Many uploads fit neither case.

Inference hooks, available to Claude Enterprise organizations, hold uploads for an allow or deny verdict from the organization's AI security server. With file checks (beta) on, each file frame gives one of four answers in `file.sensitivity_labels.type`, and each needs its own handling:

- `found`: compare each `label_id` with the blocked GUIDs and deny on a match.
- `not_applicable`: decide from the frame's other fields, and its content if sent.
- `unreadable`: the studio must choose allow or deny as policy.
- `not_checked`: this needs an explicit policy choice too.

An unrecognized value goes down the `not_checked` path.